The inventory-planner skill in Anthropic's Small Business plugin explains why Claude should not compute seasonal factors from short sales histories. It describes a factor derived from nine months of data as "arithmetic performed on an assumption." Such a factor comes out looking like a real number, for example "1.6x for June", and it then gets used to buy real stock. The skill adds that the owner already knows their season better than that number does, and that asking takes one line.